The `id` field in a batch content moderation response from Claude identifies a flagged message by its position in the batch, meaning the group of user messages sent in one Claude API prompt. Because the value is an index, it retrieves the original text directly. In this Python loop, `user_comments` is the submitted list and `response_obj` is Claude's parsed JSON reply:

```python
for violation in response_obj["violations"]:
    print(f"""Comment: {user_comments[violation["id"]]}
Violated Categories: {", ".join(violation["categories"])}
Explanation: {violation["explanation"]}
""")
```